One request can return both the details of a claude.ai chat (its name, user, model, project and tags) and the conversation itself. A Claude Enterprise organization gets this from the Compliance API by putting the chat's ID into `GET /v1/compliance/apps/chats/{chat_id}/messages`, the Get chat messages endpoint, using a Compliance Access Key that holds `read:compliance_user_data`. The conversation comes in `chat_messages`, ordered by `created_at`, alongside metadata that includes `organization_uuid`, `href`, `updated_at` and `deleted_at`. If the user deleted the chat in claude.ai, `deleted_at` is populated, `name` is empty and the messages come back without their content.